To keep an API key out of the values that every user of a Claude Code cloud environment can read, don't define it as an environment variable there, since those values are visible to all of them. If the environment is Anthropic-hosted and the key is one that the agent proxy (Anthropic's proxy that adds stored keys to outgoing requests) can attach, the feature to use is a network secret.